**Anthropic Java SDK 2.16.0 and 2.17.0**

Versions 2.16.0 and 2.17.0 of the Anthropic Java SDK both came out in March 2026. Version 2.16.0, dated 2026-03-06, gave the client support for memory tools. Version 2.17.0 followed on 2026-03-16 and reflected the general availability (GA) of the thinking display setting.